Each eligibility list in the Claude API is named by a policy attestation key, a string like `efs_edc_20261119`. If a request for a list's versions comes back with none, check that key, because a value that matches no list returns no versions. On the beta List Eligibility Lists endpoint (`GET /v1/user_profiles/eligibility_lists`), which serves only Anthropic-approved platforms, the key goes in the query parameter that every request must include: `policy`.